**Q: We run a big monorepo too. I figured Brex just kept one CLAUDE.md for the whole thing. Is that what they did?**

No, Brex spread the context out. As reported in Anthropic's October 2025 article, each major directory in Brex's monorepo has its own CLAUDE.md file containing domain-specific context. This practice, called structured context management, is one of the best practices that became standard as adoption of Claude Code, Anthropic's agentic coding solution, spread across Brex. The files help people too: new engineers can understand subjects such as Mastercard integration details or banking regulations without relying on tribal knowledge.